**Sending and receiving as separate steps in a Python conversation with Claude Code**

In an interactive conversation, the Claude Agent SDK for Python splits the exchange in two: the program awaits a call that sends the prompt, then loops over the response messages. Both steps happen inside an `async with` block that opens the client with its settings. The methods are `query` and `receive_response`, and the class providing them is `ClaudeSDKClient`.

```python
from claude_agent_sdk import ClaudeAgentOptions, ClaudeSDKClient

options = ClaudeAgentOptions(system_prompt="You are a helpful assistant")

async with ClaudeSDKClient(options=options) as client:
    await client.query("Greet Alice")
    async for msg in client.receive_response():
        print(msg)
```